**Which Anthropic profile files can go into git?**

*I see two JSON files with my profile's name in the SDK's configuration directory. Is either one safe to commit or bake into a Docker image?*

The one under `configs/` is safe, and the one under `credentials/` is not.

`<config_dir>/configs/<profile>.json` is the config file. It contains `version`, the `authentication` block, `organization_id`, `workspace_id`, and `base_url`. It is non-secret, so committing it or building it into an image is fine.

`<config_dir>/credentials/<profile>.json` is the credentials file, and it is secret. Inside are `version`, the cached `access_token`, `expires_at`, and, for interactive sign-in, a `refresh_token`. The Anthropic SDK writes this file with mode `0600`. Keep it out of your repository and your images.